**Why would calling Claude on Bedrock need Marketplace permissions? I'd rather not leave those on a developer role forever.**

You don't have to. With Claude in Amazon Bedrock, the first call to each Claude model in an AWS account can start a subscription to that model through AWS Marketplace, AWS's store. That call needs these permissions in the role's permission set:

- `aws-marketplace:Subscribe`
- `aws-marketplace:Unsubscribe`
- `aws-marketplace:ViewSubscriptions`

The account must also have a payment method set up for AWS Marketplace purchases.

Only a model's first use in the account requires the three permissions. Once the subscription is complete for every model the account will use, you can remove them from the permission set. The requirement applies per model, so check the full list of models before removing anything.